Looking for a starting point for Claude Managed Agents in Terraform? The first configuration that Anthropic documents for its beta Terraform provider has three parts: an environment restricted by limited networking, an agent with web search and web fetch disabled, and outputs that expose the IDs required by a session. The example behind it is kept on GitHub, in the `anthropics/terraform-provider-anthropic` repository, at the path `examples/managed-agents/quickstart`.